Inside the Claude for commerce repository (https://github.com/anthropics/commerce-agents), the deployment guide documents two things for each implementation path: where the path selects its platform and which model ID format it expects. The paths of this open-source blueprint for shopping and merchant agents are the Messages API, the Claude Agent SDK, and Claude Managed Agents. The first two can run on several platforms, including Amazon Bedrock and Microsoft Foundry, while Claude Managed Agents runs on the Claude API.